**Briefing: how the Legal Productivity Plugin connects to a team's tools**

*Subject.* Anthropic's Legal Productivity Plugin, published in the anthropics/knowledge-work-plugins repository for in-house legal teams, reaches outside tools through MCP (Model Context Protocol) servers.

*Categories.* The plugin's README highlights four kinds of connection:

| Category | Examples | What it is used for |
|---|---|---|
| Chat | Slack, Teams | Team requests, notifications, triage |
| Cloud storage | Box, Egnyte | Playbooks, templates, precedents |
| Office suite | Microsoft 365 | Email, calendar, documents |
| Project tracker | Atlassian (Jira/Confluence) | Matter tracking, tasks |

These four are only part of the picture. The full list of supported integrations is in `CONNECTORS.md`, and it includes CLM (contract lifecycle management), CRM (customer relationship management), e-signature and additional options.

*Configuration.* Connections are set in `.mcp.json`. In the layout that the README shows, this file is at the top of the `legal/` folder, next to `README.md` and `.claude-plugin/plugin.json`. Two directories complete that layout. The `commands/` directory has five files, namely `review-contract.md`, `triage-nda.md`, `vendor-check.md`, `brief.md` and `respond.md`. The `skills/` directory has a separate `SKILL.md` for each skill, for example `contract-review/SKILL.md`.

*Missing tools.* According to the README, the plugin works best when it is connected to a team's existing tools, but it "gracefully degrades when tools are unavailable". In that situation it will note the gaps and suggest manual checks.

*Caution.* Whatever is connected, the plugin supports legal workflows and is no substitute for legal advice; its disclaimer tells users to verify conclusions with qualified legal professionals.